`compaction.summary_triggers` and `models.settings` each work around a provider refusal in self-hosted Claude Managed Agents. The first applies when upgrading from 0.17.0 or earlier: if a model gateway, proxy, or inference provider refuses compaction requests, list each model ID with a token count equal to 60% of its context window, or long sessions fail. The second applies from 0.16.0 or earlier: if a model gateway or Amazon Bedrock refuses or throttles requests for 128,000 output tokens on `claude-opus-4-6` or `claude-opus-4-7`, set `max_tokens: 64000` for those models.